**Q: I administer a Claude for Government tenant with several organizations. Is there one place to see usage across all of them, and can I export it?**

Open the **Analytics** page in the tenant portal. Release 2026.12.02.1 added it, in beta, to show usage for every organization in the tenant, along with estimated spend on self-managed seat tiers. It came with totals for the organizations that you select and with CSV downloads, which cover your export need. The spend figures are estimates, and in that release they concerned self-managed seat tiers. Release 2026.12.04.1 then changed the starting view: when you open the page from the menu, it shows the last 30 days of usage.